Microsoft Foundry has two hostings, and each has its own model list for client-side fallback, the beta Claude SDK middleware that retries refused Messages API requests. Hosted on Anthropic, Foundry matches the Claude API with twelve models: Claude Fable 5.2, 5.1 and 5; Mythos 5.2, 5.1 and 5; Opus 5.6, 5.5 and 5; Sonnet 5.6 and 5.5; and Haiku 5.5. Hosted on Azure, it supports five: Claude Opus 5.5, Opus 5, Sonnet 5.6, Sonnet 5.5, and Haiku 5.5.